A freelance consultant gets a one-line message from a client: "Our Zoom video thing doesn't work, can you help?" Before guessing, he needs to narrow down what kind of project this is. The forum-questions reference for the Zoom Video SDK, part of the Zoom plugin in Anthropic's knowledge-work-plugins repository, lists "Fast Routing Questions" to ask first. The first is the platform: Web, React Native, Flutter or Linux. Next comes the UI style, meaning whether the client uses the UI Toolkit or a Custom UI. The third is what is being built, for example a 1:1 call, a group session, an audio-only room, screen share or recording. Later parts of the same reference give separate answer patterns for the UI Toolkit and for React Native or Flutter, so these replies tell the consultant which part applies.